**How much bookkeeping does a toggleable mode need? Do I keep reminders in a separate history?**

Four fields and one list cover it. `ModeAgent`, the agent class in Anthropic's Python orchestration mode example for the Claude API, initializes them like this:

```python
def __init__(self, model: str, mode_on: bool = True):
    self.model = model
    self.mode_on = mode_on
    self.messages: list[dict] = []
    self._mode_announced = False
    self._exit_pending = False
    self._turns_since_reminder = 0
```

`mode_on` is the switch for default subagent fan-out and starts as `True`. The private fields record whether the model has been told, whether an exit notice is owed, and how many user turns have passed since a reminder. No second history exists: user turns, assistant replies, tool results and system reminders share `self.messages`, which persists across `turn()` calls. The reminders are mid-conversation system messages, so model and platform support is required.